The Investment Thesis is the first item written in Step 4 of Task 5 (Report Assembly) of the initiating-coverage skill, the step devoted to synthesis sections. The skill is part of the equity-research plugin in Anthropic's anthropics/financial-services repository. The thesis runs 800-1,200 words and rests on 3-5 key pillars of 200-300 words each. Claude is told to lead with a key statistic, quantify the financial impact and include a timeline.